**We'd need a developer to build our own Asana AI Teammate, right? Nobody on my team codes.**

According to Arnab Bose, Asana's Chief Product Officer, you would not. He told Anthropic that creating a custom AI Teammate, one of Asana's Claude-powered agents, calls for neither engineering resources nor technical expertise. The setup he described has three steps: describe the role, give the Teammate instructions, and point it at the right projects. Bose offered two examples of teams doing this for themselves. A compliance team can set one up to check submissions against regulatory checklists, and an HR team can build one that triages requests from employees.